**A controllable, auditable way to work in existing processes**

Making it easier for teams to get answers and act directly inside the tool that holds their processes is the stated aim of one integration on the Claude marketplace. Its listing names two things it supplies toward that aim: real operational context, and a way of working within existing processes that it calls controllable and auditable. The integration making this claim is Process Street, and the action happens within Process Street itself.